**Why is `delegate_email` missing on some checklist delegation events? I expected it on every one.**

It appears only in one case. On the Compliance API `admin_setup_checklist_step_delegated` activity, which records a Claude Enterprise admin setup checklist step being delegated to a teammate, `delegate_email` is present only when the delegate is not yet an organization member.

For a delegate who already belongs to the organization, read `delegate_user_id`, the member's tagged ID. That field is absent when the step went to an email address that has not joined the organization. Code reading these records from `GET /v1/compliance/activities` should check both optional fields to find out who received the step.